Elicitation in the Model Context Protocol (MCP) lets a tool request information on demand. The Final proposal SEP-1034, created on 2025-07-22, describes this as a way to mitigate complex API designs. A tool does not have to resort to convoluted parameter handling to collect everything up front, because it can ask for what it needs at the moment it needs it. SEP-1034 builds on that benefit by adding default values for string, number and enum fields.